Hotel-group analysts want Claude to look up how the occupancy tables are laid out and then open a ticket when a column looks wrong. The developer writing the instructions is unsure how to spell the two tool names.

The instructions are an Agent Skill, and the tools come from MCP (Model Context Protocol) servers. A Skill should always refer to such tools by their fully qualified name, in the format `ServerName:tool_name`. That is the MCP server name, a colon, then the tool's name within that server.

```markdown
Use the BigQuery:bigquery_schema tool to retrieve table schemas.
Use the GitHub:create_issue tool to create issues.
```

In the first line, `BigQuery` is the server and `bigquery_schema` is its tool. In the second, `GitHub` is the server and `create_issue` is its tool. The server name always comes first. Writing it this way avoids "tool not found" errors, especially when multiple MCP servers are available.